**Decision guide: ambiguity during an unattended morning-plant-pulse run**

Morning-plant-pulse, the overnight reporting skill in the Claude for Manufacturing plugin, is built to run when nobody can answer a question. These are the rules it gives Claude for unclear cases.

**Which production day?** If a `## Plant context` block exists, take the range from it and state which was used. If none exists, use the latest complete production day found in the exports, say so in the freshness banner, and add "no plant profile" to the gaps. Never block on the missing profile, and never pick today's date, which has no data.

**Which dashboard, when two artifacts share the exact Operations Command Center title?** Use the one at the stored URL. Failing that, use the most recently updated. Name both either way.

**Plan and output spell a part differently?** Check the profile's `### Approved normalizations` list, whose entries are used as they stand. For anything else, neither drop the row nor join it silently. Show the variance labelled provisional, print both spellings verbatim, and list each normalization as "proposed, awaiting approval" for the reader to accept or reject.

**Is a one-sided record (class 6) a problem?** Decide its class from its own type and dates, not from a familiar part number. A genuine one belongs only under "Checked, nothing wrong", unnumbered and uncounted. With `contradicted_by` set, it goes in the numbered Data problems table and its count as "one-sided, contradicted by" the named record.

**How many rows are duplicates?** Count only those colliding on work order, shift and production day, taken from the query. A row for the same work order on another shift is not part of the duplicate. Give the total row count and the colliding count, with the filter shown in the figures block.